**Checks fail everywhere after a "trial" merge**

On Tuesday morning, developers across Nadia's company report the same red check in unrelated repositories. The evening before, she had merged a draft of shared review rules into `claude-config` with `mode: observe`, expecting a harmless trial.

The draft is a Claude Approvals organization policy, a `.claude/approvals.yml` in one config repository that sets rules for the whole GitHub organization. Organization policies are on by default. Observe mode means the **Claude Approvals** check shows what the rules would decide, but it offers no shelter from a broken file: if the file is invalid, the check fails in the organization's other repositories too, even in observe mode.

Nadia should look for the error in that file and merge a valid version into the default branch of `claude-config`, since Approvals reads policy files from the default branch.